**Five mistaken assumptions about Claude Opus 4.8**

Each statement below sounds plausible to a developer using the Claude API, and each is wrong for Claude Opus 4.8.

1. **"Our Opus 4.7 prompts must be rewritten."** Claude Opus 4.8 does well on existing Claude Opus 4.7 prompts with no changes. Its notable strengths are memory tasks, vision, knowledge work and agentic work over long horizons.

2. **"The model thinks unless we switch that off."** The default is the opposite. A Claude Opus 4.8 request gets thinking only when it explicitly includes `thinking: {type: "adaptive"}`, the setting for adaptive thinking.

3. **"Answers come out at roughly one standard length."** Length follows the model's own judgment of how complex the task is. With Claude Opus 4.8, a simple lookup usually produces a shorter reply, and open-ended analysis usually produces a far longer one.

4. **"Effort is a loose hint, and the model will do extra work anyway."** Effort, the parameter that trades capability for speed and lower cost, is observed strictly by Claude Opus 4.8, especially at the lower levels. At `medium` and `low` the model does what was asked and does not extend the job. Latency and cost benefit, but a moderately complex task at `low` may be under-thought.

5. **"Few tool calls mean something is broken."** Claude Opus 4.8 tends to prefer reasoning to tool calls, and the outcome is better in most cases. Where more tool use is wanted, higher effort increases it, especially for knowledge work. Coding and agentic search show substantially more tool usage at `high` or `xhigh`.